Ngozi's monitoring script shows when each job on her self-hosted sandbox machines last checked in, and it crashed when its date parser received a blank value. The value came from `last_heartbeat`, a string field in the response of the Claude API's Record Heartbeat endpoint (`POST /v1/environments/{environment_id}/work/{work_id}/heartbeat`, sent with the `managed-agents-2026-04-01` beta header).

That field has two forms. Normally it is an RFC 3339 timestamp of the most recent heartbeat recorded for the work item. If no heartbeat has been recorded, it is an empty string. Her fix is to test for the empty string first and parse only non-empty values as RFC 3339. A heartbeat is the request that maintains the lease on a work item, and the pre-built environment worker in the SDKs and CLI sends it automatically, so developers need not call the endpoint directly.